**Q: Is `availableModels` on the Claude apps gateway just a client-side filter? Could someone get around it by sending a different model name?**

They can't. The Claude apps gateway also enforces a policy's `availableModels` list server-side at `/v1/messages`, so a request for a denied model returns `400` whatever the client sends.

Two consequences catch admins out. First, an empty list doesn't mean "no restriction": it denies every model. Second, the check applies to the model that a session starts on before the developer has picked one. If the starting model falls outside the policy's list, it is denied like any other, so make sure sessions start on a model that the policy allows.